**Where the cost figure comes from**

Half of Tomás's engineering team works on remote build servers over SSH, and the other half stays in ordinary chats. Before he shows spending on screen, he wants to know who calculates the number and whether remote work counts.

In Claude Desktop on third-party (3P), the status line is a line of text above the message box, printed by a program set in `sessionStatusLine` (version 4.4212.0 or later). The `cost.total_cost_usd` value in its input is Claude Desktop's own sum for the session, added up on the user's device. It covers sessions in the Claude and Code tabs, including Code sessions over SSH, so both groups are covered. It is sent only while `inferenceModelPricingEnabled` is on and the session has an estimate.

With no status line set, the built-in "Session cost (estimate)" line above the message box shows the same sum.